Language server protocol (LSP) servers let Claude Code search by symbol rather than by string. Anthropic explains that grep for a common function name in a large codebase returns thousands of matches, and Claude burns context opening files to work out which one matters. LSP returns only the references pointing to the same symbol, so filtering happens before Claude reads anything. Setup takes two installs: a code intelligence plugin for the language and the corresponding language server binary. The Claude Code documentation covers the available plugins and troubleshooting.